**`BUILTIN_TOOL_NAMES` (Claude Agent SDK, TypeScript)**

`BUILTIN_TOOL_NAMES` is an alpha constant, available in Agent SDK v0.3.301 or later, that lists names of Claude Code's built-in tools in alphabetical order, such as `Agent`, `Bash`, and `Read`. MCP tool names aren't included, and some built-in tools are left out too. The SDK declares it as a readonly tuple of string literals, so `(typeof BUILTIN_TOOL_NAMES)[number]` gives you a union type of the names.

```typescript
const BUILTIN_TOOL_NAMES: readonly ["Agent", /* ...more names... */ "Write"];
```